An accountant has fallen into the habit of approving Claude's requests to read web pages without looking at them. It saves him a few seconds while a Cowork task on his computer works through vendor research.

The web fetch prompt, which appears before Claude fetches certain links, shows the address in full, and he should check it before answering. An address can carry information from the task to the site it points to.

His approval can also reach further than the address shown. A site can redirect Claude to another site, and Claude doesn't ask again when that happens. If an address looks wrong, **Deny** stops the fetch and Claude continues without the page.

The prompt described here is in the latest Claude Desktop version. Earlier versions and cloud tasks can differ, and not every account has it.